A CI job or shell script that wants a cloud code review needs a command that waits until the review is done and writes the findings where the script can read them. Claude Code provides one that waits for the findings and sends them to stdout. The review it runs is ultrareview, which needs a claude.ai account login among other requirements. The subcommand to call from the script or CI job is `claude ultrareview`.